**`ant` worker host requirements**

The `ant` worker runs tool calls for a self-hosted sandbox in Claude Managed Agents (beta). Its host has to be Linux or macOS, and `/bin/bash` has to exist at that exact path. For networking, the worker needs only outbound HTTPS. Two notes apply to macOS. The worker's bash tool runs the system Bash 3.2 at `/bin/bash`, even when Homebrew has installed a newer Bash. The macOS host also needs preparation before you use memory stores.